Claude Opus 5.6's `thinking` blocks are read by no other model, and Claude Sonnet 5.6's have exactly one other reader, Claude Opus 5.6. Moving a conversation from Claude Sonnet 5.6 up to Claude Opus 5.6 therefore keeps the earlier reasoning. Every other switch away from either model counts as a downgrade: the Claude API drops the blocks the new model cannot read, and the request still succeeds. This preserved-thinking behavior has not yet been observed directly.